A computer science student has a weekend to get a C++ program on Linux into a live Zoom video session. He wants to know the minimum sequence of calls and their order.

The quick start in the Zoom plugin's video-sdk/linux skill joins a Zoom Video SDK session in four steps. First, create the SDK object. Second, initialize it with a `ZoomVideoSDKInitParams`. Third, register a delegate as a listener. Fourth, join with a `ZoomVideoSDKSessionContext`, which returns an `IZoomVideoSDKSession*`. With the field assignments left out, the outline is:

```cpp
// 1. Create SDK
IZoomVideoSDK* sdk = CreateZoomVideoSDKObj();

// 2. Initialize
ZoomVideoSDKInitParams init_params;
sdk->initialize(init_params);

// 3. Add delegate
sdk->addListener(myDelegate);

// 4. Join session
ZoomVideoSDKSessionContext ctx;
IZoomVideoSDKSession* session = sdk->joinSession(ctx);
```

In the quick start, `init_params` and `ctx` are filled in before they are passed, with values such as the domain, session name and JWT. The skill's Session Join Pattern example has the complete code.